Six `error_code` values of the Claude API's web fetch tool cover bad input and operational failures. Each one appears inside a `web_fetch_tool_result_error`.

* `invalid_tool_input`: the input is invalid, for example a malformed URL or a scheme other than HTTP(S).
* `url_too_long`: the URL is over the 250-character maximum.
* `url_not_accessible`: the content could not be fetched because of an HTTP error.
* `too_many_requests`: the rate limit was exceeded.
* `max_uses_exceeded`: the maximum number of web fetch uses was exceeded.
* `unavailable`: an internal error occurred.